Many volumes in a secondhand bookshop's stock are too old to have an ISBN. The cataloguing prompt for Claude Opus 5.6 says "skip the ISBN if there is none", but the schema demands a string.

With structured outputs on the Claude API, every possible reply needs a place in the schema, so allow `null` wherever the prompt allows a missing value. Mismatches on Claude Opus 5.6 and Claude Sonnet 5.6 can end in `stop_reason: "schema_enforcement_failed"`.

```json
{
  "type": "object",
  "properties": {
    "title": {"type": "string"},
    "isbn": {"type": ["string", "null"]}
  },
  "required": ["title", "isbn"],
  "additionalProperties": false
}
```

Avoid OpenAPI's `nullable`, which isn't part of JSON Schema and returns a 400 on these two models. For a field that uses `enum`, `const` or `allOf`, write `anyOf` with `{"type": "null"}`.